**Keeping 50+ fetched pages out of Claude's context**

Deep-research questions are heavy on fetching, and a single one can trigger more than 50 page retrievals. If Claude calls `web_fetch` directly on the Messages API, all of those page bodies pile into its context. Reading them inside the `code_execution` sandbox and returning just the needed parts avoids that. The technique is programmatic tool calling, which the Claude Cookbook notebook of June 25, 2026 (testing `claude-sonnet-5-5`) ranks as the largest single efficiency gain in its agentic search harness.